**`tool_result` tokens under a task budget**

A `tool_result` block carries a tool's output back to Claude, and its tokens count against a task budget, the advisory token allowance set with `task_budget` in `output_config`. When the client appends a new `tool_result` to the resent history, that block is content the model has not seen, so it is deducted together with whatever the model generates in that request. Task budgets are in beta on the Claude API (header `task-budgets-2026-03-13`) for supported models such as `claude-opus-5-6`.

```json
{ "type": "tool_result", "tool_use_id": "toolu_01", "content": "<npm audit output>" }
```